**Handling every kind of change to a directory listing**

Arjun is writing a bot that tells his team's channel whenever their MCP (Model Context Protocol) server's directory entry changes. He needs to know which kinds of change to expect so his code can branch on them.

In Anthropic's Compliance API activity feed (`GET /v1/compliance/activities`), the `mcp_directory_server_updated` activity records that the organization changed its MCP directory listing, identified by `mcp_directory_server_id`. Its `action` field says what changed and takes one of seven values: `edited`, `submitted`, `pending_edit_discarded`, `credential_set`, `credential_rotated`, `credential_cleared` or `unspecified`.

```
GET /v1/compliance/activities?activity_types[]=mcp_directory_server_updated
```

The list is open, and new values may be added over time. Arjun therefore gives his branching a default case that posts a generic message about an updated listing, so an unfamiliar `action` doesn't crash the bot.